Five kinds of author can stand behind a change to a Claude Managed Agents memory store on Amazon Bedrock (beta): an agent using a memory tool (`session_actor`), a person signed in through an identity provider (`person_actor`, with `issuer` and `subject`), an IAM role (`role_actor`, with `arn` and `role_id`), an IAM user, and an AWS account's root user (`root_user_actor`, with `arn`). The attribution survives redaction of the version. Each memory version stores it in the `created_by` field.